**Team plan. Can't pick Always allow for sending Outlook mail through Claude. Why?**

On Team and Enterprise plans, the Microsoft 365 connector limits 11 Outlook, Calendar, and Teams tools, among them `outlook_send_mail`, `outlook_create_event`, and `teams_send_chat_message`. Users can't choose Always allow (use without asking) for one of them unless an admin set that tool to Always allow on or after November 9, 2026. Otherwise you confirm every use until the limit is removed, on or after December 9, 2026. Organizations that first added the connector after November 9, 2026 are exempt from the limit. Those that have enabled HIPAA aren't part of these changes to default blocks and limits, so the limit stays for them.